The Zoom plugin's Windows console example for the Zoom Video SDK follows a fixed order. `CreateZoomVideoSDKObj()` returns an `IZoomVideoSDK*`, which is then initialized, given a listener (a delegate object that receives callbacks) and joined to a session. The Windows message loop runs next, and cleanup comes last.

```cpp
IZoomVideoSDK* sdk = CreateZoomVideoSDKObj();
sdk->initialize(params);
sdk->addListener(new MyDelegate());
sdk->joinSession(context);

// Windows message loop runs here

sdk->leaveSession(false);
sdk->cleanup();
```